**Design note: how the Claude Code GitHub Action authenticates**

A workflow that uses `anthropics/claude-code-action@v1` settles two separate sign-ins: one to reach Claude, and one to act on GitHub.

**The starting point.** Running `/install-github-app` inside Claude Code prepares both. The command requires repo admin, and it walks through installing the GitHub app and storing the Anthropic API key as a secret on the repo.

**Reaching Claude.** When the run calls the Claude API, the `anthropic_api_key` input is required:

```yaml
      - uses: anthropics/claude-code-action@v1
        with:
          anthropic_api_key: ${{ secrets.ANTHROPIC_API_KEY }}
```

There are two exceptions on the Claude API route. A run can authenticate with `claude_code_oauth_token`, which comes from a Claude subscription. It can also use workload identity federation, which is set up through a Claude Console service account and involves no stored secret.

A run may skip the Claude API altogether and go through a cloud provider. The input `use_bedrock` routes it through Amazon Bedrock, `use_vertex` through Google Cloud's Agent Platform, and `use_foundry` through Microsoft Foundry. These routes sign in with the cloud account, and `anthropic_api_key` isn't used with them.

**Acting on GitHub.** The `github_token` input is optional. When it is omitted, the action's identity is the Claude GitHub app that was installed at setup, and a token belongs in the workflow only when that default has to be overridden. Signing in as the app depends on one job permission:

```yaml
    permissions:
      id-token: write
```

The job lists that line alongside whatever repository permissions the task needs.